File movement between Claude members and connectors is reported per direction in the Compliance API's effective organization settings, the list of settings in force for an organization. Sending files to a connector is covered by `connector_file_uploads_enabled`, and getting files from one by `connector_file_downloads_enabled`. Asking for a connector that the organization lacks is a separate ability, labeled "Let members request connectors" for admins and reported as `connector_requests_enabled`.